# Who can get the key on a shared server

Owen is about to let analysts run Claude on a shared Linux server where several people have root access. His company's model access uses a key that never expires, and he assumes that closing the app ends the exposure.

It doesn't. Where Claude Desktop on third-party (3P) passes a credential, an SSH remote session (version 1.40609.0 or later) runs Claude Code on the host with the organization's inference credential for as long as that process runs, including while Claude Desktop is closed. The same user account on the host, or a root user, can get it.

Owen switches to a credential that expires: single sign-on, or a credential helper that issues short-lived tokens. He lists only trusted hosts in `sshHostAllowlist`. Where users sign in on the host with AWS or Google, the engine uses credentials kept there, also while Claude Desktop is closed, and the same accounts can get those.